Origin validation, certificate handling, TLS and mTLS are examples of binding and envelope security requirements in the Model Context Protocol (MCP). Work on them is coordinated with MCP's Security IG, while the matter of how credentials are carried is coordinated with the Auth IG. The group that holds these requirements in scope, under the heading Transport Security, is the MCP Transports Working Group.